# Claude Tag: Claude as a participant in Slack

Claude Tag is Anthropic's way of working with Claude inside Slack. A person tags @Claude into a conversation, and Claude takes on real work using the organization's tools and the shared context around the request. It is available in beta on the Team and Enterprise plans, and Slack is where it works today.

Three traits define it. Claude works under its own identity. It builds context by remembering relevant information from the channels it is in. It can also follow up without being prompted: it may post when a job finishes, or tag you when a thread has stalled.

## Where you reach it

Slack users have three surfaces, meaning three places to talk to Claude without leaving Slack:

1. **Channel tagging.** Mention @Claude in a channel to hand over a task, then follow along in the thread as it works.
2. **Direct message.** Open a private conversation with @Claude.
3. **AI assistant panel.** Click the Claude icon in Slack's AI assistant header. A panel opens on the right side of the Slack window, and it gives you access to Claude from anywhere in the Slack app.

## Relation to Claude in Slack

The earlier integration, Claude in Slack, switched over to the new Claude Tag experience on August 3, 2026. An organization that wants to connect Claude and Slack should therefore use Claude Tag. Those starting fresh set it up, and those that used the earlier Claude in Slack can migrate to it.